**How do I get newer Claude Desktop builds sooner, and how do I tell that the switch worked?**

Change the release channel, the setting that determines which version the app updates to on Mac and Windows. Go to Settings > Desktop app and select "Latest" under Release channel. "Stable" is chosen in the same place.

Switching to Latest affects only the computer you're using, and it applies the next time Claude Desktop checks for updates. To check immediately, close Settings, then select Claude > Check for Updates on Mac or Help > Check for Updates on Windows. While you're on Latest, About Claude shows "latest" after the version number. Latest can be less reliable than Stable.